**In what order should a React Native app call the Zoom Meeting SDK?**

A developer who needs a call order from app launch to logout can follow six recommended steps: wrap the tree with `ZoomSDKProvider`, call `initSDK` a single time, confirm `isInitialized()`, enter a meeting through `joinMeeting` (participant) or `startMeeting` (host), let the native Meeting SDK UI and session run, and finish with `cleanup()` at shutdown or logout. This sequence is the lifecycle workflow in the Zoom plugin for Claude, which is partner-built and kept in the anthropics/knowledge-work-plugins repository on GitHub.